**Q: I've rewritten my prompt five times and Claude Opus 4.7 still skims past the hard steps of a planning problem at `medium`. What am I missing?**

The effort level, most likely. When Claude Opus 4.7 reasons shallowly on a complex problem, raise effort, the Messages API control for token spending, rather than prompting around it. In Python:

```python
client = anthropic.Anthropic()

response = client.messages.create(
    model="claude-opus-4-7",
    max_tokens=4096,
    messages=[{"role": "user", "content": "Plan a phased database migration"}],
    output_config={"effort": "high"},
)
```

Prompting is the fallback for cases where latency forces you to keep effort low. Then add targeted guidance such as "This task involves multistep reasoning. Think carefully before responding."